**Troubleshooting: Claude API cost figures that look wrong**

The first three entries concern rates computed by dividing amounts from `GET /v1/organizations/analytics/cost` by token counts from `GET /v1/organizations/analytics/usage`, two endpoints of the Usage and Cost Analytics API. The last concerns a baseline estimated without those reports.

**The computed rate is a hundred times larger than expected.** Check the unit. The cost endpoint reports amounts in cents, and a script that treats them as dollars inflates every result by a factor of 100.

**Some rows produce a rate of zero.** Look at `service_tier`. Rows in the `priority` tier carry a token cost that reads zero, which makes them useless for this division. Group both reads by `service_tier` and discard the `priority` rows.

**The organization is on a seat-based Claude Enterprise plan and no sensible rate emerges.** On those plans, the cost endpoint and the usage endpoint each reflect only usage credits. Deriving per-token rates may therefore be impossible. When it is, obtain the current rates from the person who owns the project. A remembered price is not a replacement.

**The estimated baseline disagrees with the monthly bill.** A baseline is the cost per task before any optimization, and it is sometimes estimated from the code. Compare such an estimate with whatever monthly bill is known. When the two diverge, the usual cause is conversation history that grows over multiple turns, which an estimate built from a single turn failed to count. Revisit the agent loops and multi-turn paths and account for their accumulating history.